An architect on a sales-tools team is sketching an AI assistant that will work over the company's Zoom data. One colleague wants everything done through MCP connectors, another wants direct API calls, and a third suggests mixing the two. The architect needs a structured way to settle it.

The partner-built Zoom plugin in Anthropic's knowledge-work-plugins repository has a skill for this, setup-zoom-mcp. It is meant for three situations: planning AI workflows over Zoom data, deciding between MCP and REST, and defining a hybrid MCP architecture. Run as `/setup-zoom-mcp`, it plans a Zoom MCP workflow and decides when to use MCP alone versus a hybrid REST API + MCP architecture, where REST handles what MCP alone does not cover. All three colleagues' proposals fall within the question that the skill is written to answer.